# Glossary: Five Identifiers in Claude Managed Agents

These entries cover names that appear in the beta Claude Managed Agents API and its SDKs. Method names use the Python spelling.

**`agent_with_overrides`.** A `type` value for the `agent` field on session create. The full shape is `{type: "agent_with_overrides", id, version?, model?, system?, tools?, mcp_servers?, skills?}`, where a question mark marks an optional key. Whatever fields you supply replace the saved agent's values for that one session and for no other.

**`effort`.** A key in the `model` config object. From lowest to highest its levels are `low`, `medium`, `high`, `xhigh` and `max`. Two notations are valid: a string, as in `{id: "claude-opus-5-6", effort: "high"}`, or an object, as in `effort: {type: "high"}`.

**`EnvironmentWorker`.** The worker class for self-hosted environments. You can import it yourself or let the factory `client.beta.environments.work.worker(...)` supply it, and both paths lead to one class. The neighboring client methods under `environments.work` are `poller`, `stats` and `stop`.

**`inference_geo`.** Another key in the `model` config object, set to `"us"` or `"global"`. It pins which geography serves the agent's model requests; an agent created with `{id: "claude-opus-5-6", inference_geo: "us"}` is served from `"us"`. The key is also applied when it is part of the `model` supplied through `agent_with_overrides`.

**`redact`.** The operation that Memory Versions have where other resources have a removal method, called as `client.beta.memory_stores.memory_versions.redact`. A memory version cannot be deleted and cannot be archived. Do not confuse it with a Memory, which has `delete` and no `archive`.